**Two dreams targeting the same memory store**

A 409 response to a create request in the Claude API's beta Dreams API can mean that the target memory store is still held by another dream, an asynchronous memory-reorganizing job. The conflict arises when the new request has `output_behavior` set to `update_existing` while the earlier dream writing to that store is `pending`, `running`, or recently stopped with its last writes unfinished. The reply carries `type: "conflict_error"` and an `x-should-retry` header of `false`. This error is named `BetaTargetStoreHeldErrorObject`.